**Q: We switched on mandatory SSO for our Claude Team plan last month and some people are complaining. Are we stuck with it?**

No. The requirement for single sign-on (SSO) can be toggled off at any time on Team plans, Enterprise plans and Claude Console organizations. On the **Organization and access** page, look under **Authentication** for the two switches, **Require SSO for Claude** and **Require SSO for Console**. Turning one off makes SSO optional for all users, who can then pick "Continue with SSO" or "Continue with email" at login.

For a Team plan like yours, the page is at claude.ai/admin-settings/organization, and the switch you want is **Require SSO for Claude**.